**Q: Checking before I set up an environment: the `agents` project in anthropics/claude-quickstarts needs Python 3.10 or newer, correct? Anything else?**

Correct, the README lists Python 3.10+ as the first of four requirements for the `agents` project. The second is a Claude API key, which must be set as the `ANTHROPIC_API_KEY` environment variable. The other two are Python libraries: `anthropic`, version 2.0 or later, and `mcp`, also version 2.0 or later. Both libraries can be installed with the command the README provides:

```bash
pip install "anthropic>=2.0.0,<3" "mcp>=2.0"
```

If you don't have a Claude API key yet, the repository's main README says you can sign up for free at console.anthropic.com.